Selecting **Use a different login** on a connector's test flow should send you to your product's own login page. To get there while testing sign-up from your connector (Signing in with Claude beta), log out of your product, return to the claude.ai test page and click **Test again** first. On the login page, click your Claude sign-in button and complete the connection. The expected result is the account that was created earlier through **Continue with Claude**.